Console Admin API keys, which start with `sk-ant-admin01-...`, authenticate calls to the legacy Usage and Cost API, whose endpoints are part of the Admin API. An access token with the `org:admin` scope also works, as does a personal or service account key scoped to the organization. This request for daily usage passes an Admin API key in the `x-api-key` header:

```bash
curl "https://api.anthropic.com/v1/organizations/usage_report/messages?\
starting_at=2025-01-08T00:00:00Z&\
ending_at=2025-01-15T00:00:00Z&\
bucket_width=1d" \
  -H "anthropic-version: 2026-10-21" \
  -H "x-api-key: $ANTHROPIC_ADMIN_KEY"
```